**Troubleshooting: a beta method is missing in the Anthropic Python SDK**

Resources under `client.beta` do not all carry the same set of methods. When a call names a method that the resource lacks, compare it with the cases below.

**`notices.retrieve(...)` on compliance review notices.** Notices have one method only. Call `client.beta.compliance.review.notices.list(**params)`, which performs GET /v1/compliance/review/notices and returns a page of results typed `SyncPageCursor[BetaComplianceReviewNotice]`.

**`items.list(...)` on compliance review items.** Items cannot be listed through this resource. With an item's ID in hand, call `client.beta.compliance.review.items.retrieve(item_id)`. That is GET /v1/compliance/review/items/{item_id}, and the result is a `BetaComplianceReviewItem`.

**`invites.update(...)` on organization invites.** `client.beta.organization.invites` has four methods, and `update` is not among them:

- `create(**params)` sends POST /v1/organizations/invites and returns `BetaOrganizationInvite`.
- `retrieve(invite_id)` sends GET /v1/organizations/invites/{invite_id} and returns `BetaOrganizationInvite`.
- `list(**params)` sends GET /v1/organizations/invites and returns `SyncPage[BetaOrganizationInvite]`.
- `delete(invite_id)` sends DELETE /v1/organizations/invites/{invite_id} and returns `InviteDeleteResponse`.

**`client.beta.organization.federation_rules` for federation rules.** The URL path is /v1/organizations/federation_rules, but the SDK attribute is nested as `client.beta.organization.federation.rules`. Unlike invites, rules can be edited: `update(federation_rule_id, **params)` is a POST, alongside `create(**params)` (POST) and `retrieve(federation_rule_id)` (GET). All three return `BetaFederationRule`, while `list(**params)` (GET) returns `SyncPageCursor[BetaFederationRule]`.